**New `Box` and `Text` options for Claude Code mods**

A mod's `Box` and `Text` in Claude Code, Anthropic's agentic coding tool, gained three options in version 2.1.326. One belongs to `Box`, and the other two belong to `Text`:

```
Box:   overflowX="scroll"
Text:  maxLines
Text:  wrap="clip"
```

The `scroll` value goes on the `overflowX` option of `Box`, while `clip` is a value for the `wrap` option of `Text`, next to the new `maxLines`.